A developer at a property management firm has been guessing request sizes by dividing a lease's character count by a number he picked himself. The guesses are rough, and he wants the figure for the exact request his app will send to Claude Opus 5.5.

The Claude API answers this with token counting, which is a single call. In the Python SDK it is `client.messages.count_tokens()`. It takes the same `model` and `messages` as the planned request and returns the number of input tokens in it:

```python
# messages holds the lease plus the instruction to summarize it
count = client.messages.count_tokens(model="claude-opus-5-5", messages=messages)
print(count.input_tokens)
```

He passes the model that will write the summary, because models don't all split text into tokens the same way. Files must be given as base64 in this call, since files sent by URL or file ID can't be counted.